**Response shape: `usage_report` and `cost_report` versus the Usage and Cost Analytics API**

The legacy Claude Enterprise `usage_report` and `cost_report` endpoints return time buckets, oldest first, with empty buckets included. Each bucket holds at most its top 100 groups, and `limit` counts buckets. The beta Usage and Cost Analytics API returns rows instead. They cover every combination that has data and are ranked by `order_by`. A row carries its own `starting_at` and `ending_at`, its dimensions in `group`, and its metrics in `usage` or `cost`. There, `limit` counts rows.